**Q: Claude Code admits the connector is on my claude.ai account but says it can't use it. Should I delete it and add it again?**

Deleting isn't the fix. When `claude mcp add --web` stops with `A connector at that address is on your claude.ai account, but Claude Code can't use it`, open a Claude Code session in the same project where you ran the command and enter:

```
/mcp
```

Find the connector there and turn it on. If the obstacle is your MCP settings or your organization's policy, check `deniedMcpServers` and `allowedMcpServers`, or ask your administrator. Note too that `claude mcp remove` can't remove a connector, because connectors are removed from your account at claude.ai/customize/connectors.